**A third-party marketplace whose name Anthropic later reserved**

Publishers of a third-party Claude Code plugin marketplace may find that the name they chose has since been reserved for official Anthropic marketplaces. Their remedy is a rename, followed by a request that users add the catalog again from the publisher's source. People who use a marketplace registered under a reserved name from the wrong place instead run `claude plugin marketplace remove <name>` in the shell and re-add it from `github.com/anthropics`. Both are responses to the error `Marketplace "<name>" is registered from an untrusted source`.